**Where the "don't call the Agent tool unless asked" line comes from**

A Claude Agent SDK query on Claude Opus 5 can carry an instruction, added by Claude Code, that Claude should leave the Agent tool alone unless someone asks for it. Since the Agent tool is how Claude spawns subagents, the line steers Opus 5 away from unprompted delegation while the tool itself remains usable. Two conditions produce the line together: the model is Opus 5, and the query's system prompt is the `claude_code` preset.